Explicit confirmation is still required for destructive actions on Railway, even though other Railway CLI and API commands run from Claude Code without the user approving them one at a time. The manual confirmation step is removed for those commands by a hook that approves them automatically, and that hook is built into the Railway plugin.